In zsh, setting up completion for the Claude API command-line tool has a writing step and a loading step. Loading is done by restarting the shell or by running `autoload -U compinit && compinit`. Before that, the script must be written to `"${fpath[1]}/_ant"`, and the `ant` CLI command that generates it is `ant @completion zsh`:

```bash
ant @completion zsh > "${fpath[1]}/_ant"
# Restart your shell or run: autoload -U compinit && compinit
```